The Ask Vazen plugin for Claude, which offers conversational analytics on Vazen retail data, is made up of two components. One is a connector called Vazen, which connects to mcp.vazen.com. The other is a skill named present-retail-data, which sets how retail figures are presented. Both appear under "What's included" on the plugin's Claude marketplace listing.